# Investigators and verifiers compared: two waves of Claude subagents

A `Workflow` call in Anthropic's orchestration-mode example (Claude API, Python, model `claude-opus-5-6`) produces two rounds of subagents. `Workflow` is a custom tool through which the main model, the orchestrator, hands out independent subtasks. The first round investigates them, and the second round checks the first.

| | First wave (investigators) | Second wave (verifiers) |
|---|---|---|
| Starts | When the fan-out begins | After the first wave completes |
| User prompt | One subtask | The subtask, its result and an instruction to refute it |
| Method | Investigate directly with bash | Re-derive the claims instead of trusting the result |
| Rule on doubt | Check facts instead of guessing | Default to refuted |
| Output | Findings | A verdict, with summary `refuted: <why>` or `confirmed: <why>` |

**What the waves share.** Verifiers reuse the same subagent path, so they receive the same system prompt. That prompt tells the model it is one agent in a larger parallel fan-out with a single subtask, that it should check facts with bash, that it must finish by calling `report_findings` exactly once, and that it should return findings, not narration.

Both kinds of subagent also end the same way. Calling `report_findings` stops the loop, and the tool's input (`summary` and `findings`) is returned as indented JSON. A subagent that exhausts `MAX_SUBAGENT_TURNS` returns "(subagent hit the turn limit before finishing)" instead.

**How to read a verdict.** Imagine an investigator claims that a function lacks error handling, and its verifier answers "refuted". Since uncertainty also leads to refuted, the stated reason matters. The example returns the original result and the verdict to the orchestrator as a pair so that it can weigh them together.

The fan-out multiplies token usage, because one request can spawn many subagent conversations.